**Must I answer every waiting call before a Managed Agents thread resumes?**

*I believed a thread in `requires_action` stays idle until all pending calls are answered. With async tools in Claude Managed Agents (beta), I answered one of three and it flipped to `running`.*

Answering the last waiting call does move the thread from `requires_action` to `running`, but the change can come earlier. Any of these can trigger it while calls still wait on you:

- one answer
- an accepted message
- a message from inside the session, such as a subagent's reply
- an update that removes the tool of a waiting call

Don't read `running` as a promise of agent text. The thread can return to idle without the agent responding at all.